**Terraform apply fails partway for EFS storage**

The first Terraform apply for customer-owned storage on Amazon S3 might fail partway. Run the same apply again to create what's missing. Customer-owned storage is the Enterprise Frontier Safeguards (EFS, in beta) option that keeps Sealed Safety Data in your own bucket. If your own AWS account has the bucket from an earlier apply, keep the name, and either restore the folder's state or run `terraform import`.